**Matching your AWS credentials to a Claude Code sign-in option**

AWS credentials come in several forms, and Claude Code's guided setup for Amazon Bedrock accepts four of them. A profile stored under `~/.aws` is detected and offered for selection. An access key paired with its secret is another option, and so is an Amazon Bedrock API key. The fourth option uses credentials that are already present in the environment. All four appear in the authentication step of the Amazon Bedrock wizard, which `/setup-bedrock` opens.